Confirmation comes before execution for some custom tool calls in Claude Managed Agents (beta). Picture a Java service whose custom tool runs a test suite for the agent. The service should not start the tests the moment a call arrives. It first inspects the call's event to learn whether confirmation is required, and the field that tells it is `evaluated_permission`. A value of `ask` means: confirm, then run. A value of `deny` means the tool stays unrun and the call gets no answer.